**Q: Once a Claude Whiteboards session is over, the board is stuck in Claude, isn't it?**

No. When you finish brainstorming in Claude Whiteboards, the shared brainstorming board that Anthropic released in beta on November 10, 2026, Claude can turn the board into a doc or a deck. It can also bring the board into tools like Lucid, Miro, or Vani by Zoho, where you can continue working on it with your team. Before you get to that point, you can also narrow in on one area of the board: drag a box around any part of it and ask Claude questions about that part.